**The report-builder data sources reference**

`reference/data_sources.md` is a file in the report-builder skill, one of the skills in Anthropic's small-business plugin, which lives in the anthropics/knowledge-work-plugins repository on GitHub. The file is a metric-to-connector mapping: for each kind of number a report may need, it names the connected tool that supplies it, such as an accounting ledger, HubSpot, a payment processor or Shopify. It also gives Claude a rule for fetching the data: "Pull everything in one parallel batch; never serially."